After spiffe-helper starts writing a JWT-SVID, the short-lived JWT that Idira Secure Workload Access (SWA) issues, the Anthropic SDK still needs the file's location and the IDs for the Workload Identity Federation exchange. The path `/run/swa-agent/anthropic/token` goes in `ANTHROPIC_IDENTITY_TOKEN_FILE`. Four IDs go in four more environment variables on the workload: the rule's in `ANTHROPIC_FEDERATION_RULE_ID`, the organization's in `ANTHROPIC_ORGANIZATION_ID`, the workspace's in `ANTHROPIC_WORKSPACE_ID`, and the Anthropic service account's in `ANTHROPIC_SERVICE_ACCOUNT_ID`. Keep the token file readable only by the workload, since any process that reads it can call the Claude API as that workload.